**`AnthropicBedrockMantle` and user profile IDs (Python)**

`AnthropicBedrockMantle` is the Python SDK client for Claude in Amazon Bedrock (`bedrock-mantle`). Its latest version takes a `user_profile_id` argument and puts the value in the request body, where Bedrock expects the ID that attributes a request to an end customer.

```python
from anthropic import AnthropicBedrockMantle

client = AnthropicBedrockMantle(aws_region="us-east-1")

message = client.messages.create(
    model="anthropic.claude-opus-5-5",
    max_tokens=1024,
    messages=[{"role": "user", "content": "Hello, Claude"}],
    user_profile_id="uprof_011CZkZCu8hGbp5mYRQgUmz9",
)

print(message)
```